**Doesn't Claude Desktop default to restricted downloads from remote sessions? Our fleet is company-managed, and we rolled out the config by copying the local file with a script.**

It did before Claude Desktop 6.6395.0, when an unset `remoteFileDownloads` meant `limited`. From that version on, an unset key means `all` on any device where Claude Desktop finds no sign of an administrator, such as a managed profile, a policy, or Claude Code's managed settings. That holds even if your organization manages the device, and MDM enrollment by itself isn't a sign. A script-copied local configuration file is one such case, and a configuration that users applied locally is another. To restrict downloads from SSH hosts and WSL sessions on those devices, set `remoteFileDownloads` to `limited` explicitly.